The `subTransactionRollupRulePreview` query in TRES Finance returns what a rollup rule would actually roll up on its next run, not its raw all-time matches. The engine passes the date window through its own eligibility logic, which removes the current incomplete period and the unsynced/buffer tail. Sub-transactions that have already been rolled up are excluded too. The tres-rollup-review skill in the TRES Finance plugin for Claude Code describes the count in these terms.